The `event` field belongs to the YAML frontmatter of a hookify plugin rule, a `.claude/hookify.{rule-name}.local.md` file. It accepts one of five values: `bash`, `file`, `stop`, `prompt` or `all`. The example rule `warn-dangerous-rm`, shown here by its frontmatter, uses `bash` together with a regex for the `rm -rf` command.

```markdown
---
name: warn-dangerous-rm
enabled: true
event: bash
pattern: rm\s+-rf
---
```